**I use several git worktrees of one repo. Can Claude Code learn from my corrections by itself, and would I have to teach it again in each worktree?**

Auto memory covers this. It is a set of notes that Claude Code writes on its own, holding learnings and patterns: your preferences, the corrections you give Claude, and project context that Claude can't derive from the code. You don't have to maintain it manually, which is what sets it apart from CLAUDE.md files, the instructions you author yourself. Auto memory is scoped per repository and shared across worktrees, so the worktrees of your repo use the same notes. It loads only into sessions that have auto memory turned on. Subagents can maintain their own auto memory as well.